A trip-planning assistant searches the web for festival dates and then queries the company's own hotel inventory. Its developer has built three stages by hand: one to search, one to ask a smarter model for a plan, and one to run the inventory lookup.

The beta advisor tool in the Claude Messages API (type `advisor_20260301`, header `advisor-tool-2026-03-01`) can fold those stages together. It pairs a faster executor model, which carries out the task, with a stronger advisor model that supplies strategic guidance. When web search, the advisor and the custom inventory tool share one `tools` array, the executor can search, consult the advisor and call the custom tool in the same turn. The advisor's plan can also inform which tool the executor picks next, so guidance about the itinerary can shape whether another search or a hotel lookup follows.